Because any successful Zoom OAuth refresh can hand back a replacement refresh token, token storage has to keep up. The new refresh token and the new access token are saved together in one atomic write, the previous refresh token is retired once a refresh succeeds, and two refresh requests should not run at the same time against one stored token. The Zoom plugin's OAuth setup guide sums this up as treating the Zoom `refresh_token` as single-use.